**Q: I assumed Claude Tag's Jira & Confluence connector was an MCP server, or maybe just reused the Atlassian connector from my own claude.ai account. Which is it?**

Neither. The Jira & Confluence connector in Claude Tag calls the Jira and Confluence HTTP APIs. It isn't an MCP server, and it isn't a member's personal claude.ai connector.

Because it works through those HTTP APIs, pair it with plugins that cover Jira and Confluence so that Claude knows how to call the API. You add them on Claude Tag's **Skills and plugins** tab, at `https://claude.ai/admin-settings/claude-tag?access=plugins`. The connector supplies access to your Atlassian Cloud site, and the plugins supply the knowledge of how to make the calls.